A provost at a mid-sized university notices that individual professors, a few staff offices and many students are each trying AI tools on their own. She wants one arrangement that covers everybody on campus.

Anthropic's offering for this case is Claude for higher education, a comprehensive university-wide plan for institutions. It includes an institution's students, its faculty and its staff, so the three groups that the provost has in mind fall under the same plan.

Anthropic says Claude helps universities and colleges do three things more effectively: advance research, support teaching and learning, and run operations and student support systems. To take the matter further, the provost would contact Anthropic's Education team, which is where Anthropic directs institutions that are interested in the plan.